**If the Console lets me disable operator-only auth, am I ready?**

*I assume the Claude Console validates my Linked billing setup before letting me stop tokenless billing by the operator service account.*

Its validation is narrow. The Console confirms just three things about your app: it has `billing:attribution`, it has `offline_access`, and it has a default workspace.

Two checks are left to you before you turn off operator-only authentication:

* Every linked customer has a refresh token in your store.
* Requests sent with those customers' OAuth access tokens succeed.

They matter because afterward only a customer's own token can bill them, and a customer whose refresh token you've lost can't be billed until they link again. Claude Platform OAuth is a beta service.